**Console tracing setup for the Anthropic PHP SDK**

The console tracing setup is a short OpenTelemetry configuration that prints each span to the console. An exporter created by `ConsoleSpanExporterFactory` is wrapped in a `SimpleSpanProcessor`, the processor is given to a `TracerProvider`, and the provider is registered globally together with a trace context propagator. A plain `new Client()` for the Claude API follows.

```php
use Anthropic\Client;
use OpenTelemetry\API\Trace\Propagation\TraceContextPropagator;
use OpenTelemetry\SDK\Sdk;
use OpenTelemetry\SDK\Trace\SpanExporter\ConsoleSpanExporterFactory;
use OpenTelemetry\SDK\Trace\SpanProcessor\SimpleSpanProcessor;
use OpenTelemetry\SDK\Trace\TracerProvider;

$tracerProvider = new TracerProvider(
    new SimpleSpanProcessor((new ConsoleSpanExporterFactory())->create()),
);
Sdk::builder()
    ->setTracerProvider($tracerProvider)
    ->setPropagator(TraceContextPropagator::getInstance())
    ->buildAndRegisterGlobal();

$client = new Client();
```